# Decision Guide: Changing a Product Counsel Setup in claude-for-legal

These questions cover edits to the practice profile of the product-legal plugin in the anthropics/claude-for-legal repository.

**Has setup been completed?** The customize skill has Claude check `~/.claude/plugins/config/claude-for-legal/product-legal/CLAUDE.md` and read the shared `company-profile.md` one level up. When the plugin config does not exist, or `[PLACEHOLDER]` values remain in it, Claude is to send the user to `/product-legal:cold-start-interview`. Customize is meant only for a profile that already exists.

**Is it a single adjustment?** Then `/product-legal:customize` is the command to use. It changes one thing, such as an escalation contact, a risk calibration, the launch review framework, the marketing claims posture or a matter workspace path. The user neither repeats the full interview nor edits YAML by hand.

**Which area holds the setting?** The skill's map offers eight: Company / who you are, Launch review process, Review framework, Risk calibration, Marketing claims, People, Workflow and Integrations.

**Does it describe the company as a whole?** Company name, industry, jurisdictions, practice setting and stage belong to the shared profile. Claude is to write them to `~/.claude/plugins/config/claude-for-legal/company-profile.md` and point out that the change affects all 12 plugins. Any plugin that reads the jurisdiction footprint will see the new value.

**Is the goal to drop a review category?** The skill forbids deleting a section. Claude is instead to offer this marker and to name the plugin or team that picks the category up:

```
[Not in scope — route elsewhere]
```